A site reliability engineer worries about the day an AI coding assistant gets fooled and tries to run a damaging command. He wants to know whether anything besides the assistant's own judgment stands in the way. That concern is one of six vendor questions in Anthropic's "The enterprise guide to securing coding agents," dated November 23, 2026: "Are actions automatically inspected outside the model before they run?" The guide's reason for asking is that external checks can catch cases where the model is tricked or using bad judgment. A good answer names static analysis of commands, a separate evaluator model, and prompt injection probes. The guide's example of a weak answer is "The model is very capable," a reply that describes the model and names no check outside it.